Priya maintains build tooling and wants a log entry each time Claude runs JavaScript it wrote itself during a session. She added a hook, yet on her machine it never fires, while a colleague's log fills up.

The built-in Claude Code tool that executes that JavaScript is `REPL`. It runs the code that Claude writes in Code Mode, and it is available only when Code Mode is on. With Code Mode off, the session has no `REPL` tool, so her hook has nothing to match. Priya should first check whether Code Mode is on in her session. She should also spell the name exactly as `REPL`, because Claude Code's tool names are the exact strings used in hook matchers, permission rules and subagent tool lists.